**Design note: keeping Claude Code inside its working directories**

Claude Code has two settings that limit file access outside a session's working directories. They behave differently, so a design that relies on them should treat each one separately.

**Reads.** `permissions.blockReadsOutsideWorkingDirectories` needs v2.1.257 or later. While it is on, recognized file-reading Bash commands such as `cat` trigger a prompt when they read outside the working directories, even in the `bypassPermissions` permission mode. Retrying a command unsandboxed can also prompt. To carve out locations, use `permissions.blockReadsExemptPaths`: on an exempted path, some file-reading commands such as `cat` go by your permission rules and mode.

The read setting has a side effect on complex commands. When the shell parser can't trace a command, for example because it changes directory more than once or runs a subshell, Claude Code prompts in the same way:

```bash
(cd src && ls)
```

This subshell names only a path inside the project, and it still falls under the rule. The prompt is skipped when the command runs in the sandbox and the sandbox enforces the block. In auto mode, a classifier model can review some of these commands instead, depending on the connection and on server-side review.

**Writes.** `permissions.blockWritesOutsideWorkingDirectories` needs v2.1.314 or later. While it is on, Claude Code refuses `Write`, `Edit`, and `NotebookEdit` calls that target outside locations, apart from some of its own files.

**Remaining gap.** The write key covers only those three tools. Shell commands, MCP tools, and the programs that hooks run aren't limited by it. To restrict where shell commands can write, turn on sandboxing as well.